# Worked example: following a supplier problem through chain 5

Suppose a plant using the Claude for Manufacturing plugin (anthropics/claude-plugins-official on GitHub) writes up a nonconforming part. Each step below crosses a handoff contract, a file in `shared/contracts/` that defines what one skill emits and what its consumer reads. A chain is a numbered sequence of skills.

First, `ncr-writeup` emits the nonconformance in the shape of `ncr.md`, and `root-cause-capa` consumes it. Chains 2 and 5 both use this contract.

Next, `root-cause-capa` passes `supplier-caused-flag.md` to `supplier-quote-request`. The flag is listed for chain 5 alone.

Bids then come in. `supplier-quote-request` emits each one at ingest as a `supplier-bid.md` payload and reads them back for comparison. This contract, the eighth (2026-10-13, supplier RFP loop), matches what the mandated response format in `bid-comparability.md` asks for. If a supplier ignores the format, the fields that it did not supply are visible. When the buyer decides, the skill emits the selection record. The contract's other consumer, `quote-build`, takes an awarded bid as an outside-processing line.

Alongside these handoffs, `ncr-writeup` and `root-cause-capa` emit `quality-register-record.md` (chains 2 and 5), which feeds the Quality Register dashboard. Each run that writes a row rebuilds that dashboard. Chain 3 has a comparable contract, `pulse-day-record.md`, which `morning-plant-pulse` emits for the Operations dashboard's trend and the next pulse run reads.

Now suppose a run is repeated. A contract whose consumer is a live dashboard is a stored record, not a handoff between two skills, and a later run rebuilds the dashboard from rows that earlier runs wrote. Stored records obey the usual contract rules and one extra: every write is keyed. The repeated run therefore overwrites its own row and never adds a second.